**One beta value for a codebase that uses both fallback forms**

A project might name its rescue model explicitly in some Claude API calls, as in `fallbacks=[{"model": "claude-opus-4-8"}]`, and send the scalar `fallbacks: "default"` in others. Both are forms of the beta server-side `fallbacks` parameter, which retries a refused request on a fallback model. A single beta value covers the two cases, so a shared constant can serve the whole project. That value is `server-side-fallback-2026-07-01`, passed in Python through `betas` on `client.beta.messages.create(...)`:

```python
betas=["server-side-fallback-2026-07-01"]
```